**Q: My MCP App's frame vanished in the MCP Inspector when it tried to load another page, and one of its tool calls fails with -32602 without my server logging anything. Bug?**

Both are intended sandbox behavior in v2. The Inspector holds an app's frame to a policy built from the CSP (Content Security Policy) grants it was approved for. When the frame starts to navigate away from the document the host loaded, the Inspector closes the relay, removes the frame and tells you why.

The JSON-RPC error `-32602` comes from the Inspector, which refuses an app's `tools/call` before it reaches the server in two cases: the server does not list that tool, or the tool's `_meta.ui.visibility` excludes `"app"`. Check that the tool is listed and visible to apps.